**I made a client profile with `jwt-claim-enforcer`. Is it active now?**

*Trying to restrict Keycloak to grants from self-hosted Claude Managed Agents.*

A profile has to be applied by a client policy, so add one. Give the policy an `identity-provider-alias` condition that lists the deployment's identity provider, and have it apply your profile. Inside the profile, the `jwt-claim-enforcer` executor must limit the claim `platform` to the value `managed_agents`.

This arrangement replaces the `typ` check that Keycloak doesn't perform, and it works because only workload authorization grants carry `platform`. To test it, change the executor's claim name to one that grants lack, such as `platform_test`, and call a tool in a new session while no agent is working. The session's deployment log must show an `answer` of `invalid_request`. Undo the change, and the same call must work.